**Q: Our proxy shows the Claude Office add-in posting trace data to `api.anthropic.com`. When does it do that?**

With a Claude account sign-in, Claude for M365 can also send its diagnostic traces, with fewer fields, to `api.anthropic.com`. Those requests carry the user's Claude account token, which identifies the account.

Three conditions must all hold before the add-in sends them. It has loaded the organization's settings, those settings name no custom collector (an OpenTelemetry collector the organization configures), and Anthropic's records show that the organization is not HIPAA-regulated. Claude for Government does not send these traces at all.